The cause of a permission mode switch in Claude Code, with values such as `"exit_plan_mode"`, `"shift_tab"` and `"auto_gate_denied"`, is reported in the `trigger` attribute of the OpenTelemetry event `claude_code.permission_mode_changed`. Queries should allow for that attribute to be missing, because it is absent for some changes, including a mode set by the SDK with `setPermissionMode()`. The mode being left, such as `"plan"`, `"auto"`, `"default"`, `"acceptEdits"` or `"bypassPermissions"`, appears in `from_mode`, and the mode being entered appears in `to_mode`.